At a university, audiovisual technician Hana wants a small app that shows how each lecture-hall meeting room is configured and lets her change that configuration. She asks which Zoom permissions cover looking and which cover changing.

Two endpoints are involved, and the partner-built Zoom plugin in Anthropic's knowledge-work-plugins repository lists their granular OAuth scopes (per-endpoint permission strings) in `granular-scopes.md`. Get Zoom Room settings uses a read scope, and Update Zoom Room settings uses an update scope. Both come in an `:admin` and a `:master` form:

```
Get Zoom Room settings
  zoom_rooms:read:room_settings:admin
  zoom_rooms:read:room_settings:master

Update Zoom Room settings
  zoom_rooms:update:room_settings:admin
  zoom_rooms:update:room_settings:master
```

The resource name, `room_settings`, is the same for both endpoints, and only the action changes from `read` to `update`. A view-only version of Hana's app would correspond to the first pair alone.